Better Claude summaries can come from changes before and after the model call as well as from prompt wording. For long documents, the Claude Cookbook's summarization guide (August 7, 2024) advises trying several ways of splitting the text into parts, which it calls chunking strategies. To lift the quality of the summary once it has been generated, the guide proposes adding further steps to the workflow, described as post-processing.